The `/v1/organizations/rate_limits` endpoint of the Claude Rate Limits API, part of the Admin API, responds with a `data` array and a `next_page` field. Each element of `data` describes one rate limit group. It has an `id` (prefixed `rlt_` in the documented examples), `"type": "rate_limit"`, a `group` object, `models`, and `limits`, a list of `{type, value}` pairs. This shortened example keeps one entry, and its `next_page` is `null`.

```json
{
  "data": [
    {
      "id": "rlt_01NwFawrTvAijwqn8AjKVBPS",
      "type": "rate_limit",
      "group": {
        "type": "model_group",
        "id": "rlg_01Hq7YkP3mZ9dTwRx4cVbN2s",
        "display_name": "Claude Opus 5.5"
      },
      "models": ["claude-opus-5-5", "claude-opus-5-6"],
      "limits": [{ "type": "requests_per_minute", "value": 4000 }]
    }
  ],
  "next_page": null
}
```